Removing a pattern row from Claude Tag's **Auto-join channels** table takes away more than the Slack channel name pattern. It also detaches the bundles the row carried, which had been attaching in every matching channel Claude is in. The environment that the pattern's rule sets goes with those bundles. Editing patterns or a row's bundles needs an Owner of the Claude organization.